The repository's own rules in REVIEW.md of anthropics/anthropic-sdk-python report as Important a `*Param(...)` constructor in a Markdown doc or in `examples/`, where request params are dict literals. The README's message follows that form:

```python
{
    "role": "user",
    "content": "Hello, Claude",
}
```

The rules also report code that `./scripts/format` would change, such as missing blank lines between tests. CI does not check formatting.